**Q: Since Zoom's UI Toolkit gives me a prebuilt interface, I figured I could skip the Video SDK token, or at least build it in the browser. Is that OK?**

Neither shortcut is OK, according to the UI Toolkit preflight runbook in the partner-built Zoom plugin (anthropics/knowledge-work-plugins). Its first check, "Confirm Token Source," says the UI Toolkit still needs a Video SDK JWT, meaning a JSON Web Token, even though the interface is prebuilt. It also tells you where to create it: "Generate JWT server-side only (never expose SDK secret client-side)." The SDK secret stays on your server, and the JWT is generated there. The runbook lists an invalid or missing JWT as one likely cause when a session won't join.